**Worked Example: Requesting a Training Program With Hevy in Claude**

Suppose someone who tracks gym sessions in the Hevy mobile app wants a new program for the summer. After adding Hevy from its Claude marketplace page (claude.com/marketplace/plugins/hevy), they could type the example prompt that the listing supplies:

> "Build me a 4-day split to get jacked this summer in Hevy"

This request uses the plugin's building capability. According to the listing, Claude can build routines and training programs when asked and save them directly to the user's Hevy account.

Five of the plugin's tools have names that begin with create or update:

- `create_hevy_plan`
- `create_hevy_routine`
- `create_hevy_routine_folder`
- `create_custom_exercise`
- `update_hevy_routine`

The four create tools name a plan, a routine, a routine folder and a custom exercise. The one update tool names a routine.

Three rendering tools are also part of the plugin:

- `render_hevy_plan`
- `render_hevy_routine`
- `render_hevy_workouts`

Two of these pair by name with a create tool: `render_hevy_plan` shares its subject with `create_hevy_plan`, and `render_hevy_routine` shares its subject with `create_hevy_routine`. The third, `render_hevy_workouts`, names workouts, a word that appears in none of the create or update tool names. The person making the request phrases it in ordinary language, as the sample prompt shows, and the prompt itself mentions no tool by name.